A team that joins an Anthropic program links its AWS account in the Verification Portal, sees the link succeed, and assumes that setup is over. For one program, a task remains, and it remains for Google Cloud projects too. If the program is the Cyber Verification Program, the team has to turn on program access for the linked account as a separate action after linking.